# Background images and digital signage in the Zoom Rooms Content API, side by side

The Zoom Rooms Content tag of the Zoom API has 31 operations covering two kinds of material: the background image library, under `/rooms/content/background`, and digital signage, under `/rooms/content/digital_signage`. The methods below come from the endpoint inventory `rooms.md` in the Zoom plugin for Claude, kept in the anthropics/knowledge-work-plugins repository.

| Path suffix | Background library | Digital signage |
|---|---|---|
| `/contents` | `GET` | `GET`, `POST` |
| `/contents/{contentId}` | `GET`, `DELETE` | `GET`, `PATCH`, `DELETE` |
| `/defaults` | `GET` | not listed |
| `/folders` | `GET`, `POST` | `POST` |
| `/folders/{folderId}` | `GET`, `PATCH`, `DELETE` | `GET`, `PATCH`, `DELETE` |

Signage accepts `POST` on `/contents`, which adds a digital signage URL under the operation ID `AddadigitalsignageURL`. It also accepts `PATCH` on a single content item to update that item's attributes. The background library lists neither method on those paths.

The background library has two reads that signage lacks in the inventory. One is `GET /defaults`, which lists the default background image library contents, and the other is `GET /folders`, which lists folders. Signage folders can be created and then fetched, updated or deleted by `{folderId}`.

File endpoints for both kinds sit outside the `/rooms` prefix and follow the same convention, with `POST` adding and `PUT` updating:

```
POST /zrbackground/files
PUT  /zrbackground/files
POST /zrdigitalsignage/files
PUT  /zrdigitalsignage/files
```

The first pair handles background image library content, and the second handles digital signage images or videos.